Whether Claude Code treats a hook filter as plain text or as a pattern comes down to its characters. A dot, caret, or any symbol outside letters, digits, underscore, hyphen, space, comma, and pipe turns the value into a JavaScript regular expression with no anchoring (except the lone `"*"`). Stay within that set and you get exact comparison, with `|` or `,` separating alternatives, although `FileChanged` and `StopFailure` allow fewer characters there. To fire on every occurrence, write `"*"` or `""`, or leave the field out. That field is `matcher`.